It is Monday, and a solo marketing consultant faces three chores: an overflowing inbox, clients who haven't paid, and an afternoon meeting with a company she barely knows.

Each is a typical request for Claude Duet, the research preview of Claude that works in the apps you've connected. She could type or say:

- "Clear out anything in my inbox that I don't need to read."
- "Check Stripe for unpaid invoices and draft reminder emails for me to approve."
- "Pull together a brief on this company before my 2 pm meeting."

Claude Duet is designed to ask before it deletes anything or sends a message, which matters for the first two. The invoice check uses the Stripe connector. Access takes an invitation and a Pro, Max, or Ultra plan in the US, India, Indonesia, Brazil, or Japan.